**From memory I typed `cache_control: true` to enable caching on a Claude API call. Is it a boolean, or just the string "ephemeral"?**

Neither. The field name is right, but its value is an object with a `type` key, and the string `"ephemeral"` goes inside that key. In the TypeScript SDK (`@anthropic-ai/sdk`) the line reads:

```typescript
cache_control: { type: "ephemeral" },
```

Put it among the top-level parameters of `client.messages.create`. That enables automatic prompt caching, where the Claude API caches the request's last cacheable block so that later requests repeating that context pay less for the cached portion. Three things have to match exactly: the snake_case field `cache_control`, the key `type`, and the lowercase value `"ephemeral"`. The first request still pays full cost.